Two hundred separate passes through a model's weights are needed to produce a 200-token response. Each pass predicts a single token, which is added to the sequence before the entire computation is repeated for the next one. Most of the time a Claude Code user spends waiting, and most of the output cost, arise in this one-token-at-a-time loop, as explained in Lydia Hallie's "Choosing a Claude model and effort level in Claude Code" (July 7, 2026).